"If it's free, how can anyone charge for it?" asks a shop owner whose nephew wants to sell copies of a program. The preamble of the GNU General Public License version 3 addresses this confusion. The text is reproduced in the third-party notices of the GitHub repository anthropics/skills, where it covers FFmpeg 7.0.2.

In the Free Software Foundation's words, "When we speak of free software, we are referring to freedom, not price." The preamble says its General Public Licenses are designed to make sure of four things. Users have the freedom to distribute copies of free software, and to charge for them if they wish. They receive the source code or can get it if they want it. They can change the software or use pieces of it in new free programs. And they know they can do these things.